**Worked example: one late attestation, three ways of reading**

Suppose Priya attests to the security control `directory_sync_enabled` at 15:04 UTC. An attestation is a person's recorded statement about a control, and hers produces a Security posture activity of type `org_security_control_attestation_updated` in the Compliance API Activity Feed (`GET /v1/compliance/activities`). Such activities can become queryable later than the feed's usual 1-minute indexing lag. For this example, assume hers appears at 15:40, with `created_at` still at 15:04.

**Forward-only read.** A job runs every 5 minutes and advances `created_at.gte` each time. By 15:40 its lower bound has passed 15:04, so the activity is never returned. Reading the entire feed with no filter does not rescue it, because the request asks only for newer activities. A job that only moves forward from a cursor has the same gap.

**4-hour re-read.** Each run sets `created_at.gte` to 4 hours before its start and skips any `id` already stored. The 15:45 run reads from 11:45, so it finds and stores the activity.

**Daily 15-day re-read.** Had the activity surfaced two days later, it would lie outside every 4-hour window. The once-a-day run with a 15-day window catches it, as it does any activity that becomes queryable up to 14 days after its `created_at`. An integration that already ingests the full feed should add this re-read and the 4-hour one together.

**Confirming the result.** Priya's action is also the way to test the scheduled integration with your security information and event management (SIEM) system. After someone attests to a control, keep running the read loop until the new activity is stored. One further run should then leave it alone, with no second copy stored.